A parking-garage agent asks a gate controller how many spaces are free, then quotes a price. Its developer keeps a slim history of just Claude's visible words and tool calls, and wants to know how much more has to be carried forward now that Claude Sonnet 5.6 reasons before answering.

The reasoning comes back as thinking blocks, and the Claude API has one pattern for them: add the response's `content` to `messages`, unchanged, as a single assistant message. In Python:

```python
messages.append({"role": "assistant", "content": content})
```

When the next request returns a tool result, such as the space count, this is required: every thinking block of the turn in progress must be sent. When the next request is a later user turn, such as a driver's new question, it is recommended. The API then keeps or strips blocks depending on the model and bills only those that it keeps.